The React Aria plugin in the Claude marketplace draws on the React Aria documentation content available at https://react-aria.adobe.com. Its tools are for browsing the React Aria documentation, and the content they use is the content published at that address. The plugin is presented on claude.com as a way to build accessible UI components with React Aria.